**The Choose where to import from dialog in Claude Desktop**

**Choose where to import from** is the screen that the Claude Desktop import dialog opens on in Claude for Government organizations that also have the Claude for Government Web import, which copies data from the web app. To bring in an export zip file made on another computer, click **Choose file…** in the **From another computer** row.